**`api.anthropic.com` and the Claude Code artifact policy**

`api.anthropic.com` is where Claude Code loads the organization policy that decides whether artifacts, the live pages it publishes to claude.ai, are allowed. When Claude Code can't load the policy, artifacts are unavailable, and Claude says why when you ask for one. If a proxy, VPN, or web filter is involved, ask whoever runs it to let `api.anthropic.com` through. Claude Code keeps retrying in the background, and artifacts become available once the policy loads and allows them.